**Scope change: the failure case to plan for (Linked billing beta, Claude Platform)**

A scope change in Linked billing (beta) happens when a connected customer approves scopes other than those on their connection, such as `offline_access` added to `billing:attribution`. The code exchange ends the earlier connection and makes a new one. When that exchange fails with a 5xx response, the earlier connection might have ended already. Claude API requests that you bill to this customer are refused until a new exchange succeeds.